An engineer with a laptop and a workstation thinks a remote session kept sending the same request, possibly to the wrong machine. Ingrid, the platform administrator, wants to check both points.

Two fields on Control blocks (`type: "control"`) in the Compliance API's "Retrieve remote session messages" endpoint (`GET /v1/compliance/apps/sessions/remote/{claude_remote_session_id}/messages`) help.

`host` appears on `remote_tool_call` events (the server sent the computer a request) and `remote_tool_result` events (the server refused one). It names the computer the call was for, as the session reported it, or reads `unknown` on a `remote_tool_result` whose request named none.

`input_sha256` appears on `remote_tool_call` events and is a hexadecimal SHA-256 hash of the arguments sent with the request. Equal arguments have equal hashes, so Ingrid can compare them. A request to say what became of a call may not have that call's arguments, so its hash may not match.